Code can look as if it opens the stream first and still connect too late. This happens in C# clients of Claude Managed Agents (beta) that call the plain `StreamStreaming` method on `client.Beta.Sessions.Events`, send a message, and then start iterating. No connection exists until iteration begins, so the send precedes it, and events from before the connection are not delivered on that stream. Inserting `WithRawResponse` and awaiting the call gives you an open stream to send against.

```csharp
var events = client.Beta.Sessions.Events;
using var stream = await events.WithRawResponse.StreamStreaming(session.ID);
// Send the user message here, then read stream.Enumerate().
```